Which text should an application keep when a Claude Managed Agents stream has delivered both live-preview fragments and a finished message? The fragments, gathered during generation under the key `(event_id, index)`, are scratch material and may amount to only a prefix of the full text if the server shed deltas under load. They get thrown away and replaced on screen. Previews are optional in the first place: ignoring them costs nothing in completeness or correctness. The version to render and treat as authoritative is the content of the buffered `agent.message` event.